**The wait expired: is it safe to remove the session?**

Hitting the time limit doesn't show that copying is complete. A self-hosted Claude Managed Agents server could still be moving the agent's outputs when a client stops waiting for the preview `session.files_synced` event. Any output not yet downloaded is lost with the session, because the server deletes outputs together with their session. Check your downloaded set for every expected file before issuing the session delete.